**What do I get for bumping Claude Opus 5.5 from `medium` to `high` on a long bug hunt? And is `low` usable?**

Anthropic measured all three effort levels on its internal defect-search benchmark: 130 planted defects in about 22 million tokens of Python, on Claude Managed Agents, ten runs per setting in October and November 2026. Claude Opus 5.5 worked without subagents, and the score is mean F1.

| Effort | Mean F1 | Cost per run |
| --- | --- | --- |
| `low` | 0.489 | $38 USD |
| `medium` | 0.827 | $200 USD |
| `high` | 0.850 | $236 USD |

`high` gained 2.3 points over `medium` (95% interval 0.7 to 3.9), while `medium` cost 15% less. `low` was far cheaper, but its score fell steeply on this task.